**Where does the base64 string go when I ask Claude about a JPEG?**

*First vision call, Python SDK. Do I paste it into my question text?*

Keep it out of the text. Make the `user` message's `content` an array holding an `image` block and a `text` block. The image's `source` has `type` set to `base64`, a `media_type`, and the encoded string in `data`:

```python
import anthropic
import base64
import httpx2

image_url = "https://platform.claude.com/docs/images/vision-example.jpg"
image_data = base64.standard_b64encode(httpx2.get(image_url).content).decode("utf-8")

message = anthropic.Anthropic().messages.create(
    model="claude-opus-5-6",
    max_tokens=1024,
    messages=[{
        "role": "user",
        "content": [
            {"type": "image", "source": {"type": "base64", "media_type": "image/jpeg", "data": image_data}},
            {"type": "text", "text": "What is in the above image?"},
        ],
    }],
)
```

Here `httpx2` fetches the bytes, `standard_b64encode` encodes them, and `.decode("utf-8")` turns the result into a string. The Claude Messages API also supports `image/png`, `image/gif`, and `image/webp`.